**Q: Where do I put a ceiling on what Claude Approvals can spend?**

Go to **Organization settings > Usage** (claude.ai/admin-settings/usage), which takes an Owner role. Any of three limits caps the model runs that an Approvals policy starts:

- **The organization's spend limit for usage credits** covers Approvals.
- **Code Review's spend limit** covers a policy's reviews together with Code Review's other reviews. Under **Services**, open the **Claude Code Review** row's menu and select **Edit spend limit**.
- **The classifier runs' spend limit** is set from the Approvals row's menu under **Services**, also with **Edit spend limit**. That row has no limit when it appears.

If a reseller bills your organization, ask the reseller for a limit. When Code Review reaches its limit, a check that needs Claude's review can stop passing.